You open the share dialog for a skill in Claude on an Enterprise plan, the only plan with group sharing, and the group you want isn't offered. The fix lies with an organization owner, so get in touch with one and name the missing group. The owner needs to enable that group's visibility setting called "Share resources with this group."